**One of the preinstalled Claude Desktop SSH files ended up group-writable. A quick `chmod 755` fixes that, surely?**

It doesn't fix it reliably. Another account that opened the file for writing while the owner or mode was wrong can still change its contents after `chown` or `chmod` alone. For a wrong owner, mode or checksum on the remote server or Claude Code file under `/usr/libexec/claude-desktop-ssh`, delete the file as root on the Linux host and install it again from your checked download. For the remote server, with `HELPER` set to the SSH helper version:

```bash
P=/usr/libexec/claude-desktop-ssh
install -m 0755 -o root -g root server "$P/srv/${HELPER:?}/server"
```

Then repeat the check of owners, modes and checksums, list what still runs from the folder, and as root end each program whose line ends in `(deleted)`, which also ends the work under it.